The foreword of Anthropic's guide "Claude for the financial industry" opens with the claim that AI is rapidly transforming financial services. It names three sources of pressure on executives in the sector: margins, talent, and regulation. According to the foreword, executives facing these pressures are embracing AI technology to get faster, better answers.